Limiting Claude to a list of approved Slack channels doesn't hide text posted in public channels elsewhere in the workspace. From any channel it works in that has no guests and isn't a Slack Connect channel (shared with another company), Claude Tag can look through public channels by keyword, just as any member can. For an organization handling protected health information (PHI), the allowlist therefore depends on a policy that already bars PHI from public channels. Lacking confidence in such a policy, the organization should pair Claude Tag with a different, PHI-free Slack workspace.